Caching is one of the characteristics that can be built into the HTTP service wrapping a Claude support chatbot, the API layer needed for real-time deployment. Implementing it can bring two benefits: response times can improve, and unnecessary API calls can be reduced. It sits beside Server-Sent Events (SSE) and context retention as a feature of that service.